A quality analyst at a delivery company has just seen the phone agent reconfigured and wants to try it out in a simulated run. He also has some old test material that should be cleared away.

Running agent simulations is one of the things that the Synthflow connector in the Claude marketplace supports. Synthflow is a service for building and operating AI voice agents, and its simulation tools deal with two kinds of object, cases and suites. The analyst's setup work matches `create_simulation_case` and `create_simulation_suite`, and the run itself matches `execute_simulation_suite`. For the cleanup, the connector has `delete_simulation_case` and `delete_simulation_suite`. Those two are deletions, and according to the connector's listing, destructive actions like deletions are clearly marked and confirmed.